`/turf:guide` is the walkthrough command of the Turf plugin, a self-hosted infrastructure-as-code tool for Claude Code that is built on OpenTofu. It gives a hands-on tour of Turf using real examples and covers one use case at a time. The command runs only when the user types it:

```
/turf:guide
```